**A device turns unmanaged, or shows a configuration error, after an update**

Two different symptoms shared one cause after Claude Desktop v2.37337.1 (2026-10-13). Macs with a profile, and Windows PCs with user policy, could stop being managed altogether. Windows PCs with machine policy, and Linux computers with a managed settings file, could instead report a configuration error while keeping local settings disabled. In each case the policy held only the removed names `isDxtEnabled`, `isDxtSignatureRequired`, or `isDxtDirectoryEnabled`, whose successors are `isDesktopExtensionEnabled`, `isDesktopExtensionSignatureRequired`, and `isDesktopExtensionDirectoryEnabled`.